**Q: Ten thinking blocks in the history and I want fewer. Which subsets can I send back to the Claude API?**

Any subset that is one unbroken run of the original sequence, or none at all. Preserved thinking, which validates replayed `thinking` blocks against the conversation before them, allows removal from the start (oldest first), from the end, or of everything. Keeping blocks 4 to 10 works, and so does keeping 1 to 6. You lose the reasoning you removed, while the kept blocks stay valid.

Watch the limits. A gap in the middle invalidates every later block, and restoring a removed block invalidates those produced in its absence. Adjacent thinking blocks within a turn go or stay together, and a turn whose `tool_use` still awaits its `tool_result` should keep its thinking.